**Activate a virtualenv once for every script?**

*New to Claude Managed Agents. With async tools in a cloud environment, could a setup script activate my virtualenv once so that the other scripts inherit it?*

It may work, but it isn't dependable. With async tools (beta, header `managed-agents-2026-04-01`), the agent starts scripts that make tool calls, and in a cloud environment all the scripts of a thread share that thread's shell. The working directory and environment variables can therefore carry over from one call to the next, even when a different script makes the next call. However, the shell can restart at any time, so that state can't be relied on. Have each `bash` call set up the directory and variables that it needs.